**Organization-level capability settings and custom roles (Claude Enterprise)**

The organization-level switches under Organization settings > Capabilities set the outer limit for custom roles on a Claude Enterprise plan. A custom role is a named set of capabilities assigned to groups of members, and it can only grant features that are already on for the organization. If a feature is toggled off at the organization level, no custom role can give anyone access to it. Any feature an admin wants to control per group therefore has to be enabled for the organization, a step that requires the Owner role.